Puzzle drafts for a crossword editor's assistant are uploaded with a one-week lifetime. A month's worth have lapsed, yet their entries still clutter the draft list, and the developer assumed that lapsing meant everything was wiped.

Expiration in the Files API is a lifecycle feature, not a guaranteed-deletion control. Once a file passes `expires_at`, its content can no longer be retrieved through the API and is released from the storage quota. The underlying content may be retained for a limited period for safety review before permanent deletion, and the metadata stays visible for up to 30 days.

`DELETE /v1/files/{file_id}` covers both of the developer's needs. Called before expiry, it deletes a rejected draft ahead of schedule. Called on an expired file, it removes the metadata immediately. In Python:

```python
client.files.delete(file_id)
```